A data analyst named Tomás prefers a desktop window to a terminal. His team uses Claude through Amazon Bedrock, and he wants the **Code** tab of the Claude Desktop app to do the same. He found setup steps for the Claude Code CLI and IDE extensions and wonders whether those are the ones to follow.

For the **Code** tab, the Claude Desktop app itself has to be configured for Amazon Bedrock, and who does that depends on how the app reached the machine. When the organization installed it, the administrator is the one who configures it for Amazon Bedrock, so Tomás should ask his administrator. A person who installs the app on their own follows the single-machine setup steps for Claude Desktop and enters the connection and model values for Amazon Bedrock. Tomás's IT department put the app on his computer, so his next step is a request to them.